Mapping a whole process, estimating what it costs to execute and tracing a bug to a specific stage are all possible when agents follow a predefined path. Edge cases and novel scenarios that fall outside that structure become harder to handle as a result. Anthropic's "Building Effective AI Agents" guide describes this trade for sequential workflows and calls the benefit operational predictability, which it considers the pattern's key advantage.